**Q: I'm new to OEE reporting. Does the Claude for Manufacturing daily report give me one percentage per machine, or more than that?**

More than that. OEE, overall equipment effectiveness, has three components: availability, performance and quality. The daily-production-report skill in the Claude for Manufacturing plugin computes OEE per asset or line and always shows those three components separately. It tells Claude to read the skill's `reference/oee.md` file before computing, with the warning that the denominators carry real traps. One rule covers incomplete data: a missing component is never substituted with 1.0. If an export gives no basis for performance on a line, for example, performance is not filled in as 1.0.